The zoom-apps-sdk skill in the partner-built Zoom plugin keeps its documentation in four folders. `concepts/` covers architecture, running contexts and security. `examples/` holds complete working code for a quick start, In-Client OAuth, Layers immersive and camera modes, collaborate mode, guest mode, breakout rooms and app communication. `troubleshooting/` has common issues, debugging and migration notes. `references/` documents the APIs, events, the Layers API, OAuth and Zoom Mail.